A newly appointed head of security at a logistics company has learned that her developers now let AI agents write much of their code. She wants a firsthand account from an organization that has already had to secure this way of working.

One such account is "How Anthropic secures its AI-native software development lifecycle," written by Anthropic Deputy CISO Jason Clinton and dated July 21, 2026. It details how Anthropic's Security Engineering team secures a software development lifecycle (SDLC) in which AI authors 80% of merged code, covering the processes at specific stages and the principles behind them.

She should read it alongside Anthropic's Zero Trust for Agents framework. Clinton says the article is intended to be combined with that framework, because everything in it uses the framework's security design ideas in the implementation.